**You already have `ca.crt` and `ca.key` from an earlier install**

Before generating another certificate authority (CA) for a Claude Enterprise MCP tunnel, ask three questions about the one you have. Did you create it for the same certificate option? Is it active on the tunnel? Has setup run without refusing it? Three yes answers, as with a CA shared by several clusters, let you use those files and go straight to pointing the setup component at them, with nothing to create or add. The working copy of the key gets deleted once setup is done. This shortcut belongs to "Your own CA".